**Checking how your organization pays before you publish**

Before publishing a Linked billing app, look at how your own organization pays for the Claude API. Buying prepaid credits puts you on the standard path of domain proof and review by Anthropic. Receiving invoices from Anthropic for API usage, with no prepaid credits bought, puts you on a different one, where the app goes live without review. Linked billing, currently in beta under Claude Platform OAuth, calls that second way of paying invoiced billing.